Meeting the base host requirements for a self-hosted Claude Managed Agents (beta) worker is not always the end of setup. One feature brings extra host requirements when sessions use it, and on a Mac it calls for a preparation step on the host first. That feature is memory stores, which the worker copies locally into `/mnt/memory/<store>/` when it claims a session. Plan for those added requirements before attaching a store to sessions on your own machines.